When the signing key for agent tokens sits in a key management service, a self-hosted Claude Managed Agents server needs to know both the service and the key. An AWS key is identified by its ARN, paired with the provider value `aws_kms`. A Google Cloud key is identified by the resource name of a single key version, paired with `gcp_kms`. The identifier belongs in `agent_identity.kms_key.key`, which is mandatory once the provider value is present in `agent_identity.kms_key.provider`.